# How to Manage SMS Campaign Numbers with the Zoom Phone API

These steps use endpoints from the Zoom Phone inventory (`skills/rest-api/references/phone.md`) in the partner-built Zoom plugin of anthropics/knowledge-work-plugins. Prefix each path with `https://api.zoom.us/v2`. The name in parentheses is the operation ID, and words in braces are path parameters that you fill in. Check the Zoom API Hub page of each operation for its exact scopes first.

1. **Find the campaign.** List SMS campaigns with `GET /phone/sms_campaigns` (`listAccountSMSCampaigns`). Read a specific one with `GET /phone/sms_campaigns/{smsCampaignId}` (`GetSMSCampaign`).

2. **Assign a number.** Send `POST /phone/sms_campaigns/{smsCampaignId}/phone_numbers` (`assignCampaignPhoneNumbers`) to assign a phone number to the campaign.

3. **Review opt statuses.** A `GET` request to `/phone/sms_campaigns/{smsCampaignId}/phone_numbers/opt_status` (`getNumberCampaignOptStatus`) lists the opt statuses of the numbers assigned to the campaign.

4. **Update opt statuses.** Change the method to `PATCH` and keep the path from step 3. This operation is `updateNumberCampaignOptStatus`.

5. **Unassign a number.** Removal names the number in the path: `DELETE /phone/sms_campaigns/{smsCampaignId}/phone_numbers/{phoneNumberId}` (`unassignCampaignPhoneNumber`).

Sending a text message is not among the SMS Campaign tag's operations. It belongs to the separate SMS tag, where `POST /phone/sms/messages` (`postSmsMessage`) posts an SMS message. Of that tag's seven operations, `postSmsMessage` is the only one that does not use `GET`.